Confirming how a credential travels from the `ant` CLI to the Claude API does not require exposing it. The HTTP trace printed by `--debug` reveals that the key goes out as a bearer value and names the header that carries it, but masks the key itself. What appears on stderr is `Authorization: Bearer <REDACTED>`, which identifies `Authorization` as the header in use.

```bash
ant --debug beta:agents list
```